When people signing in with Claude see your homepage's hostname and not your app's name and logo, the live OAuth app is back under review. In this beta feature, that follows an edit such as renaming the app, uploading a different logo, setting a new homepage, or registering a redirect URI without an exemption under the domain rules. Such edits don't wait for approval before being saved. Most of the time users can go on signing in until Anthropic finishes the change review.